Attaching both a privacy referral and a product counsel referral to every AI use case classification would be boilerplate, and Claude is told not to do it. A handoff, meaning a pointer from the triage to another plugin's workflow, should appear only where it is actually relevant to the case at hand. That relevance rule closes Step 5, "Cross-plugin handoffs", of the use-case-triage skill in the ai-governance-legal plugin, which Anthropic publishes in its claude-for-legal repository.